**How Claude stops silent redirects from embedded apps**

An app embedded in Claude could otherwise send a user to another site without that user noticing. To prevent this, Claude pauses before navigating and shows the destination URL for the user to confirm. The pause is triggered whenever an MCP App asks to open a web URL through a `ui/open-link` request, unless the request qualifies for a directory connector's allowlist bypass. The dialog the user sees is titled **Open external link**.